`"inference_geo": "us"` in the `model` object pins a Claude Managed Agents (beta) agent to US inference. The only other value the field accepts is `"global"`, and setting the field on a model that doesn't support it returns a 400 error. The Python example below creates a pinned agent on `claude-opus-5-6`, then prints the value that the response carries in `agent.model.inference_geo`:

```python
agent = client.beta.agents.create(
    name="Geo-pinned assistant",
    model={
        "id": "claude-opus-5-6",
        "inference_geo": "us",
    },
    system="You are a helpful assistant.",
)

print(f"Inference geo: {agent.model.inference_geo}")
```